# One compaction failure, two wordings by version

When a session in Claude Desktop on third-party (3P) tries to summarize its conversation to make it shorter and the summary request fails, the text on screen depends on the app version. Newer versions display the card `Your context window is full`. Before version 2.37337, a task instead displays `This conversation is too long to continue. Start a new session, or remove some tools to free up space.` Both point to a failed automatic compaction.